A junior developer at a university IT desk is asked to pull the certificates for "the library's MCP tunnel." He has the URL template in front of him and is unsure what belongs in the braces.

The template is for List Tunnel Certificates, a deprecated beta endpoint of the Admin API: `GET /v1/organizations/tunnels/{tunnel_id}/certificates`. It has a single path parameter, `tunnel_id`, a string holding the ID of the tunnel whose certificates he wants. Such an ID looks like `tnl_01Hx9Kp2RtQvMn3sWbYdLcF8`, which produces this path:

```
/v1/organizations/tunnels/tnl_01Hx9Kp2RtQvMn3sWbYdLcF8/certificates
```

A value shaped like `tcrt_01JmWq4ZxnBvR7tKpY2sLdH9` identifies a certificate, so it is not what goes there. The endpoint still serves existing integrations during its migration window and will then be removed in favor of `/v1/tunnels` on the Claude API.